**I saw `platform_clearance_workspace_grant_request_cleared` in the Claude Compliance API feed. "Cleared" means that the request was approved, right?**

No. Here "cleared" means removed. In the activity feed at `GET /v1/compliance/activities`, the type `platform_clearance_workspace_grant_request_cleared` records that a workspace's clearance grant request was removed. The activity carries `grant_type`, the clearance grant type, and `workspace_id`, the tagged ID of the workspace.

The counterpart type is `platform_clearance_workspace_grant_request_set`, recorded when a workspace's clearance grant request is created or updated. To see both kinds of event together, pass both types in the filter:

```
GET /v1/compliance/activities?activity_types[]=platform_clearance_workspace_grant_request_set&activity_types[]=platform_clearance_workspace_grant_request_cleared
```